The Kubernetes-projected service account token in an Azure Kubernetes Service (AKS) pod can be presented to Anthropic directly for Workload Identity Federation with the Claude API. Doing so skips the exchange with Microsoft Entra ID that Entra Workload Identity otherwise performs. The Anthropic configuration changes accordingly: you register the AKS cluster's OpenID Connect (OIDC) issuer with Anthropic rather than your Entra tenant.